# Worked Example: A Departed Engineer and a Competing Product

An in-house lawyer using the ip-legal plugin from Anthropic's claude-for-legal repository enters one of the infringement-triage skill's example prompts:

```
/ip-legal:infringement-triage "former engineer took notes on our model architecture to a competitor — possible trade secret?"
```

Suppose the lawyer adds that the company also holds a US utility patent that the competitor's product may practice. The matter is now mixed, and the skill runs each right separately without blending them.

**Trade secret track.** The governing law comes first. The Defend Trade Secrets Act (18 U.S.C. § 1836 et seq.) covers federal purposes, and the applicable state UTSA covers the state side. If the dispute sits in New York, Massachusetts or another jurisdiction the skill treats as non-UTSA, that state's common-law test applies. Claude then flags whether the architecture is not generally known, either to the public or to others in the industry who can obtain economic value from disclosure. It also flags whether the information has independent economic value, actual or potential, derived from not being generally known. If the architecture is assembled from publicly known parts, the skill notes that a combination of public elements can be a trade secret, citing *Altavion v. Konica Minolta* and the Restatement view.

**Patent track.** The competitor's product is described in technical detail and the patent is identified. Each independent claim is charted element by element against the product, with literal infringement handled first. The doctrine of equivalents, induced and contributory infringement, and divided infringement are recorded as flags.

**Next step.** This chart only locates the strongest and weakest mappings. Should the company need infringement contentions, the skill sends it to `/litigation-legal:claim-chart`, which adds dependent claims, pin cites, claim construction flags and the required verification workflow.